**"Build an 'Ask the Company' agent" (Claude Academy use case)**

"Build an 'Ask the Company' agent" is a Claude Academy use case for engineering teams, listed at 10 minutes and built in Claude Cowork. It walks through creating an internal agent that answers engineers' questions in plain English by looking across the company's wiki, code and data warehouse. Each answer cites its source, so the engineer can check it. Typical questions include "how do I get a staging API key" and "what owns the orders table."